**Memo to organization administrators: how your Capabilities settings affect Managed Agents sessions**

The web search and web fetch settings on the Claude Console's Capabilities page (platform.claude.com/settings/capabilities) reach into Claude Managed Agents sessions. Here is what each change does to an agent's `web_search` and `web_fetch` tools.

*Switching a tool off.* Disable web search, and each `web_search` call comes back to the agent as an error result. Turn off web fetch, and `web_fetch` calls do the same. In both cases the session goes on running.

*Restricting search domains.* Developers can give each tool its own `allowed_domains` or `blocked_domains` list, and your restriction applies together with theirs. The agent receives only the search results that your domain restrictions and the agent's lists both permit. If a developer allows `docs.example.com` and `arxiv.org` for search and your settings exclude `arxiv.org`, results from `arxiv.org` do not reach the agent.

*Restricting fetch domains.* Once you set allowed or blocked domains for web fetch, a URL must clear your list and the agent's per-tool lists. Exclusion by any one of them produces an error result. Redirects get the same treatment: if a permitted page forwards to another URL, that URL must also pass your list and the agent's.

*Reading a developer's config.* Look at both tool entries, because the lists are independent. An agent may restrict `web_search` to two approved sites while its `web_fetch` entry blocks only `ads.example.com`, so a tight search list does not imply a tight fetch list.